Claude Duet, Anthropic's proactive agent for work, follows the chats and channels that a user has connected and belongs to. It flags items in those conversations that are time-sensitive, and a direct tag is not required: Claude Duet can surface a pressing message even when nobody mentioned the user in it. Anthropic described this behavior in its December 10, 2026 announcement that Claude Duet was out of research preview.